**Can an existing Claude Console key be reused for Claude Tag?**

No. A team that already holds a key from the Claude Console still needs a different credential, because the beta Claude Tag API doesn't work with Console-created keys. The person to ask is the primary owner of the team's Claude Enterprise organization, who opens claude.ai and goes to **Organization settings > API**. What the owner creates there is an Enterprise Admin API key, and it must belong to the whole Claude Enterprise organization.